**Adobe for Creativity: An Overview**

Adobe for Creativity is a plugin listed in the Claude marketplace. Its listing describes it as bringing together Adobe Creative Cloud tools for four kinds of work: images, vectors, design, and video.

The listing makes three general claims about what a user can do with the plugin. A user can edit multiple assets at once, adapt work for different platforms, and complete multi-step creative workflows for polished results. An asset here means a single piece of creative material, such as a photo or a video.

Suggested prompts show how these claims translate into requests. Editing several assets together appears as batch photo editing, where one instruction covers a whole set of pictures. The suggested wording is "Batch edit these photos — make them warm, consistent, and cinematic." That request names three qualities for the set and leaves the individual adjustments unstated.

Design work appears under the heading of on-brand content. For this use, the listing suggests asking, "Make an Instagram story for my boutique sale from the design library." The prompt specifies a format (an Instagram story), an occasion (a boutique sale), and a starting point (the design library).

Both prompts are ordinary sentences that describe the wanted result, and neither one names an individual Creative Cloud application.